**SEP-2149 on sharing operational duties in MCP groups**

SEP-2149 (Final, created 2025-01-15) is the Model Context Protocol (MCP) proposal on group governance. It says that Leads, who provide a group's operational leadership, should actively involve other people in running the group. The people named are WG Members, meaning sustained contributors with demonstrated expertise, and Participants, meaning active contributors to group discussions. The duties given as examples are preparing agendas, taking meeting notes and facilitating discussions. The wording is "should," and the SEP stands as a record of the design when it was accepted.